How hard does Claude Sonnet 5 work when nobody tells it? An agricultural co-op's developer asked this after moving a crop-rotation advisor from Claude Sonnet 4.6. Farmers were already happy with the older model's quality-focused setting, and the co-op wants a smaller bill.

The answer lies in `effort`, the parameter that trades response thoroughness against token use. Claude Sonnet 5 defaults to `high` on both the Claude API and Claude Code. That level suits complex reasoning, coding and agentic tasks where quality matters more than speed or cost.

The cost-saving step down is `medium`, and Claude Sonnet 5 at `medium` is comparable to Claude Sonnet 4.6 at `high`. With the Python SDK:

```python
client = anthropic.Anthropic()

response = client.messages.create(
    model="claude-sonnet-5",
    max_tokens=4096,
    messages=[{"role": "user", "content": "What should follow maize in field 7?"}],
    output_config={"effort": "medium"},
)
```